Wanting references for a policy handbook but not for a glossary sent in the same request runs into a Claude API rule: one request cannot combine cited and uncited documents. Either both documents have the feature on, or neither does. Whatever you send, only text is eligible to be referenced, and images never are. The switch that goes on every document is `citations.enabled=true`, written in Python as part of the block:

```python
{
    "type": "document",
    "source": {
        "type": "text",
        "media_type": "text/plain",
        "data": "Refunds are issued within ten days.",
    },
    "citations": {"enabled": True},
}
```